# Notes for a new teammate's first Claude API call

Welcome aboard. Four habits will spare you the errors most people hit in their first week with the Claude API.

**Keep the key out of the repository.** Put it in the environment, not in a source file. A key written into code can leak, and a leaked key ends in 401 `authentication_error` responses.

```bash
export ANTHROPIC_API_KEY="your-key-here"
```

**Copy model IDs exactly.** A typo in `model` comes back as a 404 `not_found_error`, not as a 400. Writing `claude-opus-56` where you meant `claude-opus-5-6` is enough to cause it. A 404 can also mean that the model is not available to your organization.

**Let the user speak first.** The opening entry in `messages` must have the role `user`. If you want a greeting in your interface, do not put it at the top of the array as an `assistant` message, because the API answers that with a 400. A valid body looks like this:

```json
{
  "model": "claude-opus-5-6",
  "max_tokens": 1024,
  "messages": [
    {"role": "user", "content": "List three uses for a hash map."}
  ]
}
```

**Rely on the built-in retries.** The Anthropic SDKs retry 429 and 5xx responses automatically with exponential backoff, with a default of `max_retries=2`. When a job needs more or fewer attempts, change `max_retries`. The three errors above (400, 401 and 404) are not retryable, so fix the request instead. One 429 is also not worth repeating: when the usage tier's monthly spend cap is reached, retries fail until access resumes.